Developers moving to Claude Code settings run from the Enterprise Admin Console need six answers: which organization to pick in the browser; how to obtain provider credentials or sign in to the gateway, Amazon Bedrock proxy, Google Cloud, or Microsoft Foundry; how to configure a proxy or certificate that managed settings previously supplied; which session data reaches an OpenTelemetry collector, where there is one; what administrators see about settings downloads if usage analytics is on; and how to sign in and what changes afterward. The administrator puts all six into the sign-in instructions sent to every developer.